`DELETE /v1/compliance/apps/chats/files/{claude_file_id}` is the Delete file endpoint of the Claude API's Compliance API. A request to it permanently deletes one specific file, the one whose ID fills the `{claude_file_id}` placeholder in the path. The operation is destructive and cannot be undone, so a script that calls the endpoint should confirm that it holds the right file ID before sending the request.